To find out whether scenario switching works in a discounted cash flow (DCF) model, a modeler can change the case selector cell by hand and confirm that the projection values update in response. The selector is the cell holding 1, 2, or 3 for the chosen case. This manual test is recommended in TROUBLESHOOTING.md, the troubleshooting guide of the dcf-model skill within the model-builder agent plugin in Anthropic's anthropics/financial-services GitHub repository.